A Go command-line tool drafts commit messages by printing the first content block of Claude's reply. It never sets `Thinking`. Everything worked on Claude Haiku 4.5, but on Claude Sonnet 5 the first block is sometimes not the message.

The default for an omitted `thinking` parameter (`Thinking` in the Go and C# SDKs) depends on the model. Thinking is on for Claude 5 and later models and for Claude Mythos Preview. It is off for all other models, which is why Claude Haiku 4.5 never showed the problem.

With thinking on, a response can start with `thinking` blocks. The tool should select content blocks by their `type` rather than by position. It should also leave room for thinking in the output cap: `MaxTokens` in Go and C#, `maxTokens` in Java and PHP, and `max_tokens` in the API itself.